Real tokens are spent whenever Claude API prompt caching is tested by repeating a request, since the usage meters come from actual responses. Two requests go out in each such test, and neither is a dry run. Approval should therefore come before execution. This cost applies to the cache probe, the throwaway script that sends a byte-identical request twice and exits non-zero if the second `cache_read_input_tokens` is zero.